From 10:00 to 10:30, the Founder stage at Code with Claude was scheduled to host a speaker from each of three companies. Takashi Ebihara represented NTT Inc, Tatsuto Fujii represented Mizuho Financial Group, Inc., and Carlos Donderis represented Mercari. Their half-hour slot appeared on the agenda under the title "Building AI-native across industries with NTT, Mizuho and Mercari".